Customers of a messaging app are complaining, yet the overview graph that platform engineer Ingrid opens looks calm. She is about to reply that the service is fine.

The checklist behind the `incident-investigate` skill in Anthropic's claude-tag-oncall plugin warns that dashboards default to avg or sum across hosts or pods, which can hide what one shard is doing. Before calling "the service" fine or broken, switch to max, or group by host, pod or shard.

It also describes the reverse trap. A per-instance metric has one series for each instance, and a consumer pinned to a single one of those series may be reading a dead instance's last minutes. The remedy is in how the query is written: aggregate across series in the query, and never index into the list to pick one out.